**Someone changed Claude's model in a Slack group DM even though Claude Tag is in read-only mode. I thought `model` was completely locked?**

It's locked with one exception, and your colleague used it. Read-only mode refuses manual changes to `instructions` and `model` unless the change is made in Slack on a group direct message. The same edit on a channel, a workspace, or the Slack defaults is refused, and so is one made in claude.ai.

The environment setting (`environment_id`) follows a similar pattern: manual changes are refused, except to start or stop using a self-hosted runner pool. An allowed change can replace what you set through the Claude Tag API (beta, Claude Enterprise organizations only), since the later change wins.